**How to recover attachments and output files that a Claude Desktop on 3P export left out**

Use this procedure when chats or tasks on a new device lack attached or output files because an earlier export from Claude Desktop on third-party (3P) omitted them. If the cause was low free disk space on the new device, import the same file again instead.

An import never adds files to a session that already exists on the device. The approach is therefore to export afresh, delete the incomplete sessions, and let the import bring them back with their files.

1. **Export again.** Update both devices to Claude Desktop 6.6395.0 or later. On the old device, export with a date range that includes the affected sessions. If the export's last screen lists items that you need, stop and resolve that export problem first.
2. **Save your new work.** Deleting a chat or task erases whatever you added since the import. Deleting a chat also erases its live artifacts, designs, and slide decks, and the new file won't restore work done on the new device. Export each design or deck you need to a file. For a live artifact, open it, click **⋯**, select **Export**, and click **PDF**; before 20.3155.0, click **⋯** and then **Download as PDF**. The PDF is a non-interactive picture of the page as it looks now. Open every copy to check it.
3. **Delete** each chat or task that is missing files.
4. **Import** the new file and click **Import as my own**. With 18.19841.0 or later on both devices, the file's designs and decks arrive as they stood on the old device at export time.

Your other sessions, projects, and scheduled tasks are left in place.